Priya administers her company's Enterprise plan for Claude, and she has half an hour between meetings to catch up on what has changed for keeping Claude secure and under proper oversight. Anthropic's webinar "Securing & Governing Claude: The Compliance API and Security Integrations" fits that gap. It runs 30 minutes and is available on demand, so she does not have to wait for a scheduled date.

The session comes from Anthropic's Product team and covers recent launches that help organizations secure and govern Claude across the business. Priya is among its intended viewers, since it is built for Enterprise plan admins. It is also aimed at security, compliance and governance teams, so colleagues in those groups are an equally suitable audience when she passes the title along.